**Q: Will missed schedules backfill after a total outage? Self-hosted Claude Managed Agents.**

Mostly no. When every server has been down, the missed runs aren't replayed one by one. Only the latest missed run starts, and only if it's less than an hour late.

Take a daily deployment that was due at 02:00. If the servers return at 02:40, the run starts. If they return at 04:00, it's too late and the run is skipped.

To see what was dropped, search the server's log for this text:

```
skipped a deployment's scheduled runs
```